**Changing the Claude Platform on AWS endpoint for Claude Code**

By default, Claude Code reaches Claude Platform on AWS at `https://aws-external-anthropic.{region}.api.aws`, where `{region}` is worked out by the same order of precedence as on Amazon Bedrock. Two situations call for a different address: a custom region, or traffic that goes through an LLM gateway. In either case, set the environment variable `ANTHROPIC_AWS_BASE_URL` to the replacement URL (the one shown is a placeholder):

```bash
export ANTHROPIC_AWS_BASE_URL="https://gateway.example.com"
```